Every month, the office manager of a property management company loses an afternoon to the same repetitive task, following steps that only she and one veteran coworker fully know. She asks how much time automation with Claude could realistically aim to save.

One figure comes from Anthropic's on-demand webinar "Agent Skills: Transform Claude from Assistant to Specialized Agent." Its claim is that tasks that take hours can become 3-minute workflows. The method it describes is encoding an organization's expertise and unique workflows into reusable Skills, so that Claude works as a specialized agent on that process. In her case, the knowledge she and her coworker hold is the expertise that would go into a custom skill. The 3-minute number is the webinar's own statement of what viewers will learn to do, not a measurement of her particular task.